**Q: I've never written code. What has supposedly changed about building software, and could someone like me use Cursor?**

Cursor co-founder Michael Truell addressed both points in a Q&A with Anthropic. Building software used to be hard, he said, because computers couldn't fill in the gaps, so programmers had to spell everything out exactly in basic statements. Over the past few years, in his view, it has started "to feel like working with a human colleague." With Cursor, his AI coding platform, he said it looks like asking a bunch of helpers to go and build parts of your software. Truell also said that people with no engineering background at all can build their own internal tools, purpose-built for their workflow.